`@anthropic-ai/bedrock-sdk`, the Anthropic SDK for AWS Bedrock, supports TypeScript 4.5 or later, written as TypeScript >= 4.5. The library gives TypeScript and JavaScript code access to the Claude API via AWS Bedrock. Version 4.5 is the lower bound, so a project on 4.5 itself or on any newer TypeScript release falls within the supported range.